The Principal Investigator (PI), in the Section 10.5 guidance of Anthropic's clinical-trial-protocol skill, conducts the study per protocol and ensures compliance with 21 CFR 50, 56, 312/812 and ICH-GCP (Good Clinical Practice). The PI reports serious adverse events (SAEs) to the sponsor within 24 hours and to the institutional review board (IRB) per its timeline. Other duties are IRB submissions and approvals, informed consent, participant safety and adverse event management, data accuracy, staff supervision and training, accountability for study supplies, protocol deviation reporting, and being available for FDA inspections.